The TRES Finance GraphQL query `accountTxsSummary` can return one address more than once, for example as different casing variants of the same EVM address or as separate rows for sender and receiver context. The `tres-export-3rd-party-contacts` skill in the TRES Finance plugin for Claude Code handles this by building a dictionary keyed on the lowercased identifier:

```python
accountIdentifier.lower()
```

For each address it keeps the original casing of the first occurrence and accumulates the inflow and outflow transaction counts and fiat values. Addresses whose `accountIdentifier` is empty or null are skipped.